**Claude Desktop OIDC config: what are the key names and fields?**

Claude Desktop v2.7032.0 (2026-09-22) introduced two MDM keys, the names used for plist or registry deployment. `inferenceIdpAuthFlow` is an enum for the identity provider sign-in flow (`browser` or `broker`), and `inferenceIdpOidc` is an object describing the OpenID Connect identity provider. In JSON configuration they map to `inference.credential.authFlow` and `inference.credential.oidc`. The shape shipped in that release was:

```json
{
  "inference": {
    "credential": {
      "authFlow": "<browser|broker>",
      "oidc": {
        "clientId": "<string>",
        "issuer": "<string>",
        "authorizationUrl": "<string>",
        "tokenUrl": "<string>",
        "bearerTokenType": "<id_token|access_token>",
        "scopes": "<string>",
        "appendOfflineAccess": "<boolean>",
        "resource": "<string>",
        "redirectPort": "<integer>",
        "redirectHost": "<127.0.0.1|localhost>",
        "additionalRedirectReferrerHosts": "<string>"
      }
    }
  }
}
```

Note that `scopes` and `additionalRedirectReferrerHosts` are strings, `appendOfflineAccess` is a boolean, and `redirectPort` is an integer.